**Cost-Prohibitive Analysis in Deal Work: The Crunched Case**

Crunched is an AI Excel analyst built for Excel power users at management consulting, investment banking, private equity and investment firms. Anthropic's customer case study on the company describes an economic constraint common to transactions. Deals run under tight deadlines with finite resources, and senior dealmakers keep identifying analyses that would be valuable but cost too much in time and capacity. Often the size of the transaction does not justify assigning more associates to it. Such an analysis is *cost-prohibitive*: it is worth having, but too expensive to produce.

Claude Opus 4.5, according to the case study, allowed Crunched to enable this economically useful work that had previously been out of reach on cost grounds. The case study presented this as a pattern that extended across project types and deal types.

Private equity supplies one illustration. Deep analysis had previously been reserved for the later stages of a deal. With Crunched running on Claude Opus 4.5, the case study reported, private equity teams applied full analytical rigor to deals that were still at an early stage.

Two dimensions of change appear in this account. The first is timing, since valuable analyses could be pursued earlier. The second is scope, since they could be pursued more comprehensively. The case study said that being able to do both economically resonated with senior dealmakers across finance and consulting, the same people who had been spotting worthwhile analyses that time and capacity constraints ruled out.